Visibility is the Claude Enterprise rollout decision covering measurement and retention. It involves the administrator holding the Owner role and those who answer for data risk, such as security, legal or compliance, wherever that function lives in the company. They need three things from the Owner: the options, the Owner's recommendation, and what each option costs to change. Visibility usually lands with the data-risk owner rather than with the Owner.